One week a translational scientist processes human tissue samples and the next week mouse samples, and she wants a single snippet that finds mitochondrial genes in both species. The names differ by capitalization: human mitochondrial genes start with `MT-`, and mouse ones start with `mt-` or `Mt-`. The data preparation reference in the scvi-tools skill of Anthropic's Bio-Research plugin handles both species by flagging any gene whose name begins with one of the three prefixes, storing the result in `adata.var['mt']` on the AnnData object. It then runs scanpy's QC metrics function on that flag, which gives each cell a mitochondrial percentage for filtering. The reference does this when the percentage is not already present.

```python
adata.var['mt'] = (
    adata.var_names.str.startswith('MT-') |
    adata.var_names.str.startswith('mt-') |
    adata.var_names.str.startswith('Mt-')
)
sc.pp.calculate_qc_metrics(adata, qc_vars=['mt'], inplace=True)
```